**What goes into the history before tool results**

Before a Python agent reports its tool output to the Claude API, the history needs Claude's own previous reply, reasoning included. Picking out only some blocks or reassembling them is risky, because the API answers altered thinking blocks with a 400 error. Sending the reply back whole avoids that. One line does it, placed right after the API call and earlier than the user message carrying the tool results:

```python
# Send the response back whole, thinking blocks included
messages.append({"role": "assistant", "content": response.content})
```

Here `messages` is the conversation list and `response` is the returned `Message`.